No two Claude model generations respond to a prompt in quite the same way. A system prompt tuned on Claude Sonnet 4.6 and later pointed at Claude Sonnet 5 can still carry lines meant for the earlier model. Finding that leftover text lowers cost without trading away quality. The practice is the prompt audit, done for the current model and again at each model change.